**Anchor entities of the data-consolidate dataset**

The `data-consolidate` skill in the Claude for Manufacturing plugin joins plant data around five anchor entities: part, production work order, sales order, lot and asset. It also keeps production work orders distinct from maintenance work orders. The reason the skill gives is that the two systems use the same word for different records.